# Decision guide: a security problem near the Anthropic SDK for Rust

A developer who spots a security weakness while using the Anthropic SDK for Rust can settle the next move with four questions. The answers come from the security policy (SECURITY.md) of the GitHub repository anthropics/anthropic-sdk-rust.

**Is the flaw in the repository's own code?**
If so, the policy applies, because its scope is the code in that repository. The finding should be reported responsibly to Anthropic.

**Is the flaw in a third-party dependency?**
In that case the report should go to the upstream maintainer, meaning whoever maintains that dependency. Anthropic adds that it appreciates a heads-up if the reporter believes the vulnerability affects the SDK project too.

**Which version of the SDK is supported?**
The policy's supported versions table contains a single row:

| Version | Supported |
| --- | --- |
| latest | Yes |

No other version is listed.

**Can the finding be discussed in public?**
A public GitHub issue is the wrong place for it. The SDK's README invites suggestions, bug reports and feature requests through issues, but the security policy tells people who discover a vulnerability not to open one. Anthropic practices coordinated disclosure for this project and asks reporters to hold off on public disclosure until a fix has been released or 90 days have passed from the initial report, whichever comes first. After a fix is available, Anthropic will publish a security advisory on GitHub.